Absolute paths are what Claude hands to the view tool when it inspects rendered slides under Anthropic's pptx skill (anthropics/skills). The skill says to pass those paths directly, as printed. They come from the listing command that runs after `pdftoppm` has written the JPEG images of the slides:

```bash
ls -1 "$PWD"/slide-*.jpg
```